**Does `/claude-api managed-agents-onboard` just print an explainer, or do I end up with Go code I can run?**

You get runnable code in your project's language, and Go is supported. The subcommand belongs to the `claude-api` skill bundled with Claude Code and scaffolds a new agent for Claude Managed Agents, which is in beta:

```text
/claude-api managed-agents-onboard
```

It works as an interview. The skill explains the mental model of Agent configs versus Sessions, templates an agent config, configures environments and tools, sets up the session loop, and then emits the code. Along the way it covers the mandatory flow of creating an agent once and starting a session for every run.